**Why a late helper's clock does not start at zero**

A helper agent that joins 182 seconds into a task opens its first turn reading `[elapsed 182s]`, or `[elapsed 182s / 600s]` when the team has a 600-second budget. Those 182 seconds already count against it, with no private timer or separate allowance of its own. In the Claude Cookbook's Python recipe "Multi-agent teams under latency pressure and budgets", this follows from sharing: the lead and every helper it spawns point to the same clock, which stores the start time and any budget. That single per-task object is an instance of `TeamClock`.